**Our dashboard has a typing effect for the coordinator. Why do the research workers only ever show up as finished blocks?**

*We run a multiagent session on Claude Managed Agents (beta) and read the session stream with `event_deltas[]` enabled. I figured worker text would trickle in there too.*

That stream will never carry it. In Managed Agents, each agent runs in its own thread, and previews (text delivered while the model is still generating it) are scoped to the thread that produces them. The session-level stream is the primary thread, so it previews the coordinator alone, and no parameter changes that. Give each worker you want to animate its own connection to its thread stream:

```
GET /v1/sessions/{sid}/threads/{tid}/stream?event_deltas%5B%5D=agent.message
```

Only a worker's plain assistant text is previewed there; its reply to the coordinator is not.